A web search made through the Claude API counts as one use, no matter how many results it returns, so the search fee does not vary with result count. The results do affect token billing. They are counted as input tokens while Claude keeps searching inside the same turn, and they are counted as input tokens again in later turns of the conversation. Result volume is thus reflected in tokens, while the use count tracks only the number of searches.